**Q: Why does `Workflow` have to go in `allowed_tools`? Won't the SDK just ask me for permission when it comes up?**

It won't ask, because the Claude Agent SDK has no interactive permission prompts. Tool calls follow the permission rules that you configure, and the SDK auto-approves the tools listed in `allowed_tools`.

`Workflow` is the tool that Claude calls to launch a dynamic workflow, passing it a JavaScript orchestration script for the Claude Code runtime to execute. Listing it approves that call. The subagents that the workflow spawns run in `acceptEdits` mode and inherit the same allowlist. You also need to request a workflow in your prompt, and in Python you need `claude-agent-sdk` 0.2.90 or later, which bundles Claude Code v2.1.154 or later.